A graduate student finds an open-source note-taking tool that can call Claude. The setup screen asks how it should connect, and he considers reusing the login from his Claude subscription.

For third-party software, tools or services, open-source projects included, the preferred way to access Anthropic services is API key authentication. He gets that through Claude Console or through a supported cloud provider. The other preferred route is linked billing, in apps that offer it: a customer links their own Claude Console organization to the app and pays Anthropic directly, without sharing an API key.

His subscription is a different matter, since the usage included in Claude's plans is designed for ordinary use of native Anthropic applications such as the web, desktop and mobile apps and Claude Code.